Homepage first, logo second: that is the order for branding a new OAuth app for signing in with Claude (beta). Enter the homepage, save it with **Save changes**, and upload the logo afterward, all on the **Appearance** tab in the Claude Console. The new app's page also displays an identifier for you to copy, one that is public: the client ID.